**`resume` combined with a session store**

`resume` is the Claude Agent SDK option that names a session to pick up again. When a `query()` call passes it together with the same session store that received the earlier transcript, the SDK loads the transcript from the store instead of the local filesystem, and the agent has full context from the earlier call. Run the resumed query from a working directory matching the original run's, because the store key encodes that directory.

```typescript
query({
  prompt: "Summarize what those files do",
  options: { sessionStore: store, resume: sessionId },
})
```

```python
query(
    prompt="Summarize what those files do",
    options=ClaudeAgentOptions(session_store=store, resume=session_id),
)
```